`fallbacks` is the request field behind server-side fallback, a Claude API beta in which the API itself reruns a refused request on a different model. Only a refusal from a safety classifier sets it off. The field takes a list of one to three model entries, tried in order with one attempt each, or the value `"default"`, which lets the refusal's category choose the model and needs the `server-side-fallback-2026-07-01` beta:

```json
"fallbacks": "default"
```

When a model refuses with a category that is excluded from server-side fallback, the API returns that refusal and tries no more models.